To stop a federation rule from admitting every token an issuer produces, Claude Platform's Workload Identity Federation refuses rules with no matchers and rules that check `audience` alone. A valid rule includes one or more of `subject_prefix`, `claims` and `condition`, and may add `audience` alongside them. Matchers combine as a logical AND, so an incoming JWT that fails any populated one is not accepted. All four are written inside the rule's `match` block.